A solutions consultant is studying how a commerce assistant's written playbooks get from files on disk into what the model sees. He has noticed directories of instructions in Anthropic's anthropics/commerce-agents repository and wants to find the code that reads them.

In that repository, the shopping agent and the merchant agent are each defined once through a prompt, skills, tool contracts and gates. The loading of skills is handled by `skills.py` in the shared `commerce_common` package. The module holds `SkillRegistry`, which has two jobs: it loads `SKILL.md` directories, and it renders the prompt index.

Since `commerce_common` holds the mechanisms both roles build on, the same `SkillRegistry` serves the customer-facing agent and the back-office agent. If a skill is missing from the rendered prompt index, `skills.py` is the module he should read first.